Anthropic's legal team described four repeatable Claude workflows in December 2025. They are marketing review, contract redlining, outside business activity review (a check for conflicts of interest), and privacy impact assessments. The workflows developed over the course of several months and a lot of experimentation, and they grew out of some of the biggest pain points that the team had identified in its own work.